Three tools and plenty of manual coordination go into the quarterly pack that Samir's subscription business sends its board, and the numbers sometimes disagree between documents. An automated pipeline of Claude Skills addresses this by chaining document formats in one script.

The Claude Cookbook notebook "Claude Skills for financial applications" (October 15, 2025; Anthropic Python SDK 2.0.0 or later, `claude-sonnet-5-5`) presents this as a production-ready pattern for complex reporting workflows. Its three steps run in order, each with its own prompt and Skill:

```python
[{"type": "anthropic", "skill_id": "xlsx", "version": "latest"}]  # 1. Excel analysis
[{"type": "anthropic", "skill_id": "pptx", "version": "latest"}]  # 2. PowerPoint summary
[{"type": "anthropic", "skill_id": "pdf", "version": "latest"}]   # 3. PDF documentation
```

The listed benefits are consistent data across documents, reduced total generation time, optimized token usage, and scaling to multiple report types. The notebook expects its example pipeline to take 2-3 minutes in total.